When the model someone wants isn't among the first ones shown in a Claude chat, "More models" displays additional options. Getting there takes two steps: click the model name beside the send button, then either choose a listed model or click "More models". The selection can be made mid-conversation and governs replies from the next one onward.